**Q: Once an estimator confirms a bid in claude-for-manufacturing, it stays confirmed whatever the customer sends later, yes?**

No. In Anthropic's claude-for-manufacturing plugin, a confirmation covers only what was shown. The intake form's `bid_decision_basis` records the recommendation the estimator ruled on. If answers arrive later and re-scoring changes that recommendation, for the inquiry or for any line, `bid_decision_state` returns to `draft`, as does the changed line's `line_bid_decision`. The `bid_decision_reset` field says what changed, and Gate 2, one of the four gates in Chain 1 (RFQ to quote), is asked again naming the change. A stale yes therefore never quotes a line that has since flipped. Declines are not reset this way, and reopening one is a new decision.